As a trailing argument to a single method call, `option.WithMaxRetries()` replaces the client's retry count for that one request in the Anthropic Go SDK. The same option given to `anthropic.NewClient(...)` works at the other level and becomes the default for every request the client makes. In the code below, the client retries nothing by default, while one Claude API call is allowed five retries. Here `params` is an `anthropic.MessageNewParams` value built beforehand.

```go
client := anthropic.NewClient(option.WithMaxRetries(0))

message, err := client.Messages.New(context.TODO(), params, option.WithMaxRetries(5))
```